**Endpoint for message threads**

`/v1/messages` with the `thread` parameter is the endpoint for message threads, a beta feature of Claude Platform. Threads work through the Messages API: the request gains `thread` and the `message-threads-2026-08-12` beta header, and the response is the usual message. The parameter tells the API either to store the conversation or to continue a stored one. To store it, the request adds:

```json
"thread": {"type": "create"}
```